**Where's the reason field on `workflow_run.status_idle`?**

*I want to show users why their run paused.*

The event doesn't carry a reason. In Claude Managed Agents (beta), `workflow_run.status_idle` tells you that a workflow run, the execution of a program the agent wrote to run many agents, has paused. Reaching the session's budget is one example of a cause, but the event itself doesn't say why the pause happened.

It also isn't a complete record of pauses. A pause at the budget sends the event, while a pause after an interrupt might not. If the budget was the cause, raising or removing it makes the run continue, unless an interrupt paused the run as well.